**A parser crash halfway through a live preview**

In a website builder, Claude produces a page layout as the input to a tool, and the designer wants to watch it appear piece by piece. The first attempt waits for the whole input, leaving the preview pane blank for a long stretch.

Fine-grained Tool Streaming in the Claude API addresses this. The client receives a tool's input while it is still being written, so the preview can begin updating before the input is finished.

The trade-off lands on the client. What arrives may be partial JSON, and it may be invalid JSON, so code that passes every received piece to a strict parser can fail. The website builder needs a path for both cases, such as keeping the last good preview on screen until the text parses. The developer should also check the feature's availability before committing to it.